**`canUseTool` as a waiting point for a browser answer**

`canUseTool`, the tool-interception callback of the TypeScript Claude Agent SDK, is where the AskUserQuestion HTML previews demo pauses for the user. When Claude calls `AskUserQuestion`, the server forwards the question to the browser, stores a promise resolver in a `Map`, and awaits inside the callback. Once the browser's answer arrives, the server resolves that promise. The callback then returns the answer in `updatedInput.answers`, and the SDK continues:

```ts
return { behavior: "allow", updatedInput: { questions, answers } };
```